The head of engineering at a game studio wants to know which skills developers use while coding, without the activity of colleagues who work in chat. The Claude API's beta Get Skill Usage endpoint can narrow results to one product surface with a `product` entry in its `filter[]` parameter:

```
GET /v1/organizations/analytics/skills?date=2026-03-03&filter[]=product:claude_code
```

A `product` value is one of `chat_cowork_unified`, `chat`, `claude_code`, `cowork` or `office_agent`. One value is conditional: `chat_cowork_unified` is accepted only where Chat and Cowork unified is available, so a script should not assume that it works everywhere. To include two surfaces, the engineer repeats the parameter, and the values combine as OR. The studio needs a Claude Enterprise plan and an API key with the `read:analytics` scope.